A Zoom meeting summary can wait until the meeting has ended, while action items should be extracted with less than 5 seconds of latency. Working paragraph by paragraph is the recommended approach for action items, and post-meeting processing is the recommendation for summarization. These timings come from the "Latency Considerations" table in the AI Integration guide of the partner-built Zoom plugin in anthropics/knowledge-work-plugins.